**Our cloud account already carries a data retention exemption from Anthropic. Does that make linking it a formality?**

No, it's a reason to wait. Contact your Anthropic account team before you link a cloud account in the Verification Portal if that account already has a data retention exemption or zero data retention (ZDR).

A related case reaches further. If your company offers ZDR to end customers, talk to the account team as well, and plan how to separate eligible traffic before you link anything, meaning any account at all. Have these conversations before you click **Link account**, because a linked cloud account is not something you can unlink on your own afterward.